**Q: Which Claude models care if a remote MCP server's tools change halfway through a conversation, and why would that be an error at all?**

Claude Opus 5.6, Claude Sonnet 5.6, Claude Fable 5.2 and Claude Mythos 5.2 do. On these four models, a change to the server's tools counts as an edit to the conversation history. The next request through the MCP connector, the beta Messages API feature that lets Claude call tools on a remote MCP server, can then return a 400, even though your code resent the same messages.

Multi-turn code avoids this by pinning the tool list. Send beta `mcp-client-2026-09-15` on every request instead of `mcp-client-2025-11-20`, and pass each assistant message back unchanged. That beta is offered on the Claude API and Claude Models on Google Cloud (Anthropic managed).